**The same call, a different system prompt after upgrading**

A bare Python call such as `query(prompt="Hello")` ran with Claude Code's system prompt under the Claude Code SDK (v0.0.x). After migration, that unchanged call gets only a minimal system prompt, and the TypeScript equivalent changes in the same way. Restoring the old behavior takes an explicit request for the `claude_code` preset. The cause is a breaking change to the default, introduced in Claude Agent SDK v0.1.0.

```python
options = ClaudeAgentOptions(
    system_prompt={"type": "preset", "preset": "claude_code"}
)
```